**Can I pass `version=0` as a placeholder when updating a Claude Managed Agents agent, or reuse a version number I cached earlier?**

Zero isn't valid: `version` is optional, but when present it has to be at least 1. A cached number works only while it still equals the agent's current version. If someone updated the agent after you read it, the request fails with a 409 error, and that holds even when every field you send is identical to what's already stored.

To recover from the 409, read the agent again to get its current `version`, then retry with that value. If you want no version check at all, leave the field out of the request. Claude Managed Agents is in beta.